**The `cwc-fix` health check**

The `cwc-fix` command in Agent Battle, a Minecraft workshop in anthropics/cwc-workshops, tells Claude to run every part of a health check and then reason from the results. The check has five parts: running processes, local bot state, relay registration, the event server's leaderboard endpoint, and recent errors. Three of those parts use these commands:

```bash
ps -eo pid,comm,args | grep -E 'java.*server.jar|node.*bot.js|node.*server.mjs|cloudflared' | grep -v grep
curl -fsS -m 3 http://localhost:8088/state 2>&1 | head -c 400 || echo "(unreachable)"
tail -20 /tmp/mc-server.log /tmp/mc-bot.log /tmp/event-local.log 2>/dev/null
```